To work with memory stores, the memories inside them and the versions of those memories through the Claude API, a developer calls endpoints that share one root, `/v1/memory_stores`. Together these endpoints make up the Memory Stores API, whose documentation appears among the beta pages of the Claude API reference at platform.claude.com.